Which setting makes an MCP tunnel in Claude Enterprise run an image that you rebuilt with a forward proxy's CA depends on the image and the deployment method. For `tunnel-client`, Docker Compose reads `TUNNEL_CLIENT_IMAGE` in `.env`, and Helm reads `tunnel.client.image` in `values.yaml`. For `tunnel-gateway`, the matching names are `PROXY_IMAGE` and `gateway.image`. Compose variables take the form `<repository>@<digest>`. Helm takes separate `repository` and `digest` values, placed inside the `gateway` and `tunnel` keys that already exist.